Grace is an Owner of a Team organization at an agricultural research firm. She has decided not to merge chat and Cowork for now, yet the agronomists want Claude to analyze field-trial data and produce figures.

Claude Science (beta) adds those research tools to Claude. It works best with the **Chat and Cowork unified** setting turned on, but a Team or Enterprise organization that keeps the setting off still has a path. Members can use Claude Science in Cowork tasks on their own computers, with fewer features. It doesn't run in Cowork tasks in the cloud.

Grace should check two exclusions. The option isn't available if the organization has HIPAA compliance enabled, or if it uses a customer-managed encryption key for only some workspaces. When a customer-managed key covers the whole organization, additional steps and limits apply.